**How should a script in an Agent Skill take its input, and what if a required value is missing?**

Accept every input through command-line flags, environment variables or stdin. Agents run Agent Skill scripts in non-interactive shells, so a script that stops to ask a question blocks indefinitely.

When a required input is absent, report it with a clear error that guides the next attempt instead of prompting. A deploy script that was called without its environment flag could respond this way:

```
$ python scripts/deploy.py
Error: --env is required. Options: development, staging, production.
Usage: python scripts/deploy.py --env staging --tag v1.2.3
```

That message names the missing flag, lists the allowed values and shows a complete working command, which the agent can read and use to call the script again.